A data-cleaning startup first ran its agent worker as one long-lived process. Now it launches a fresh container for every customer job and must decide which credentials to hand each container.

In Claude Managed Agents (beta) self-hosted sandboxes, one of them is the work-item secret, a per-session credential that Anthropic issues on the claimed work item. It posts the session's events and accesses the session's memory stores. How it reaches the code depends on the layout:

- **In-process worker:** it picks the secret up from the work item, which is why the original design needed no extra step.
- **Sandbox per session:** you forward it into the sandbox yourself as `ANTHROPIC_WORK_SECRET`, or pass it explicitly as `work_secret=` (Python), `workSecret` (TypeScript) or `WorkSecret` (Go).

Inside the container, `EnvironmentWorker`'s `.handle_item()` (Python) services the already-claimed item and falls back to `ANTHROPIC_WORK_SECRET` for the secret.